After compiling his Go weather program on a Mac, a freelance developer typed `./weather` into Claude for Desktop's settings file, since that is how he starts it from his terminal.

Claude for Desktop needs the absolute path instead. For a compiled Go MCP server (a Model Context Protocol program that offers tools), the entry in `claude_desktop_config.json` contains just a `command` pointing at the binary:

```json
{
  "mcpServers": {
    "weather": {
      "command": "/ABSOLUTE/PATH/TO/PARENT/FOLDER/weather/weather"
    }
  }
}
```

Two things are communicated by this entry: an MCP server named "weather" exists, and Claude for Desktop should launch it by running the binary at that path. To find the path, he runs `pwd` from the project directory on macOS or Linux. The equivalent in Windows Command Prompt is `cd`, and a Windows path also needs double backslashes or forward slashes plus the `.exe` extension. He saves the file and restarts the app.